**Deploying to a host without elevated rights**

When a user connects to a Linux or macOS host from Claude Desktop on third-party (3P), version 1.40609.0 or later, the app places a remote server and the Claude Code engine under `~/.claude/remote/` in the SSH user's home directory. The remote server then starts the engine for the SSH remote session. Neither the installation nor the startup of these two pieces calls for `sudo`. Administrators should nonetheless check what the SSH user is allowed to do on that host, including through `sudo` rules.